Claude Cowork handles a set of small daily jobs for Travis Bryant of Anthropic, who says most of the time he saves with it falls into about 90 minutes of these wins, which he also calls micro-optimizations. Each morning a scheduled task runs a skill that scans his Google Calendar and books a conference room for any external meeting that lacks one. A second skill prepares him for customer calls before each meeting, pulling spend from BigQuery and pipeline status from Salesforce into a brief.